A model called through the Claude API can give today's right answer and still fail an eval case, because the reference (gold) answer records a fact that has since changed. Cases that mention library versions, prices, API responses or dates carry this risk. An auditor handles it by finding out when those reference answers were most recently confirmed. In the eval health checklist for Claude Platform, this item is called staleness.